Selecting text with the mouse in Claude Code's fullscreen rendering or agent view puts that text on the clipboard as soon as the selection ends. To keep the clipboard as it was and rely on a keyboard shortcut for copying, turn off **Copy on select** in `/config`, an option shown while fullscreen rendering is on. Editing `~/.claude.json` works too:

```json
{
  "copyOnSelect": false
}
```

The key is `copyOnSelect`, its default is `true`, and an entry for it in `settings.json` is ignored.